**Troubleshooting: missing or incomplete `api_response_body` events in Claude Code**

*No response bodies reach the backend.* Turning on OpenTelemetry export in Claude Code isn't enough for this event. `claude_code.api_response_body`, whose `event.name` is `"api_response_body"`, is logged when `OTEL_LOG_RAW_API_BODIES` is set, so check that variable first. The event describes successful API responses only. A failed request is logged as `claude_code.api_error`.

*The JSON in `body` stops early.* With `OTEL_LOG_RAW_API_BODIES=1` (inline mode), Claude Code serializes the Messages API response into `body` and truncates it at the content limit, 60 KB by default. Look for `body_truncated` with the value `"true"` to confirm the cause, and read `body_length` for the original size in UTF-16 code units. Switching to `OTEL_LOG_RAW_API_BODIES=file:<dir>` stores the untruncated body in a file.

*A filter on `body_truncated` being false matches nothing.* The attribute is simply left off when nothing was truncated, and it is always left off in file mode. Test for its absence.

*The thinking text isn't there.* The inline `body` includes the id, content blocks, usage and stop reason, but extended-thinking content is redacted.

*A response can't be matched to its request.* Join on `request_body_id`, which the response event shares with the `api_request_body` event that it answers. Add `message.uuid`, the UUID of the response's final transcript entry, to tie both bodies to a transcript message. If `request_body_id`, `message.uuid` and `message.id` (the API-assigned `id` of the response body) are all missing, check the version, since the three require Claude Code v2.1.274 or later.